**`bypassPermissions` with `allowUnsandboxedCommands`: a warning**

`permissionMode: "bypassPermissions"` combined with an enabled `allowUnsandboxedCommands` lets the model in the TypeScript Agent SDK execute commands outside the sandbox autonomously, without approval prompts. The exception is the set of actions that no permission mode auto-approves. `allowUnsandboxedCommands`, part of the `sandbox` option, defaults to `true` and lets the model set `dangerouslyDisableSandbox: true` in tool input, which gives the command full system access. Together, the two settings effectively allow the model to escape sandbox isolation silently.

```typescript
// Lets the model leave the sandbox without approval prompts
options: {
  sandbox: { enabled: true, allowUnsandboxedCommands: true },
  permissionMode: "bypassPermissions"
}
```